**Will the kiosks still connect?**

Hundreds of museum kiosks answer visitor questions by calling the Claude API. They run an old networking library limited to TLS 1.2, the encryption protocol version, and the app pins Anthropic's certificates, trusting only the ones it has stored. The developer wants no surprise connection failures.

Anthropic announced on December 18, 2026 that the TLS certificates for the Claude API, Claude Console, and claude.ai were changing to P-384 keys. Most clients need no changes, but these kiosks need two checks:

- A client or proxy using TLS 1.2 without P-384 must enable TLS 1.3 (recommended) or P-384.
- Anyone pinning Anthropic's certificates should check their pins.

The announcement also said the Claude API will require TLS 1.3 in the future. Upgrading the kiosks to TLS 1.3 covers both the certificate change and that later requirement.